**`model_context_window_exceeded` as proof that the window is full**

`model_context_window_exceeded` is the `stop_reason` that the Claude Messages API returns when a response has filled the model's context window. Because the API reports this itself, a developer can set a large `max_tokens` without measuring the prompt beforehand. Seeing this value means the reply holds the most tokens possible for that input size, and the text should be treated as truncated. Requests that enable Resumable Messages (beta) follow the Resumable Messages steps for this stop reason instead.

```python
if response.stop_reason == "model_context_window_exceeded":
    print(f"Generated {response.usage.output_tokens} tokens (context limit reached)")
```